**Q: We reach Claude through a cloud provider, not Anthropic's API. I figured an LLM gateway only pays off for Claude Code if you're on Anthropic directly.**

That isn't so. An LLM gateway sits between Claude Code and your provider, and four of its benefits apply whether the upstream is Anthropic's API or a cloud provider: credential management (the provider key stays server-side), usage tracking by developer or team, cost controls such as budgets and rate limits, and audit logging of every model request.

Provider switching is the one exception. Changing providers without reconfiguring developer machines depends on the gateway exposing a single Anthropic-format endpoint regardless of upstream. A gateway that exposes your cloud provider's own format ties the client configuration to that provider.